**Compare the CA fingerprints**, a cleanup step after a Claude Enterprise MCP tunnel domain or ID correction, produces one decision about the corrected install's certificate authority (CA) on the wrong tunnel. If another install on that tunnel prints an identical fingerprint, the CA is kept there. If none does, an Owner revokes the CA with the corrected install's fingerprint on the wrong tunnel's page in step 3. The step is skipped when no other tunnel is involved.